A newsroom's city-council tracker, running on `claude-opus-5-6`, adds to one background file after every meeting. The logs now show that file being requested once, then again with a pair of line numbers. The handler ignores the numbers and returns the opening portion both times.

This traffic is expected with the Claude memory tool, whose file operations the application carries out. Claude's tool description says that `view` truncates the text view of files longer than 16,000 characters, so follow-up ranged views of long files are normal:

```json
{
  "command": "view",
  "path": "/memories/council.txt",
  "view_range": [200, 320]
}
```

The handler should honor `view_range`. `[start_line, end_line]` returns those lines, counted from 1, and `[start_line, -1]` returns everything from the starting line to the end of the file.